Five minutes remain before Marcus joins a call with a distributor he last spoke to weeks ago. He handles partnerships for a medical equipment supplier, has been in meetings all morning, and needs to know quickly what is likely to come up.

For this moment, the EULER for Partner Managers plugin includes a skill called `partner-briefing`. Its Claude marketplace listing says the skill generates a pre-meeting briefing about a specific partner and describes the result as a 30-second read. The briefing covers three things: what the partner will want to discuss, what the manager should bring up, and key stats from the last 30 days.

Marcus would ask for a briefing on that one distributor ahead of the meeting. He should keep the time window in mind, because the stats cover the last 30 days. The plugin's skills serve partner-relationship managers at customer-admin scope.